**One activity says both `lapsed` and `accepted_risk`. Is that contradictory?**

*Found it in our stored Security posture events. Did someone accept a risk or not?*

The two values fit together, and that activity is not an acceptance. On an `org_security_control_attestation_updated` activity from the Compliance API Activity Feed, an automatic change such as an attestation ending (`action` of `lapsed`) keeps the attestation's `status`. A rule that checks only `status == "accepted_risk"` would match it, and so would a `control_failed` rule in the equivalent case. Anthropic's sample rules prevent this by leaving out automatic changes:

```sql
type == "org_security_control_attestation_updated"
AND status == "accepted_risk"
AND actor.type != "system_actor"
```

Without the last line, automatic changes get reported as if they were decisions.